**What accumulates in a long computer use session**

Every screenshot that an application returns to Claude's computer use tool becomes part of the conversation history and adds roughly 1,000–1,800 input tokens. Thirty captures therefore amount to about 30,000–54,000 tokens. Tokens are only one of the quantities that grow. The Claude API also limits the number of images in a request and the size of the request, and an agent loop has to shorten its history before reaching either limit.

The images themselves should be base64-encoded PNG or JPEG, accompanied by relevant metadata such as a timestamp or the display state. Compressing large ones can improve performance.

A further threshold appears once a request carries more than 20 images: each image's width and height must then meet a stricter limit. Captures of 1920x1080 or smaller satisfy it. Those that exceed it should be resized before they are first sent; a loop that prunes can instead prune often enough to hold 20 images or fewer.

The method for shortening history depends on the model. On models with preserved thinking, use on-demand compaction, which is in beta. Pruning, meaning the removal of older screenshots, is to be avoided on those models because it invalidates later thinking. On other models, pruning is the recommended method. Remove several screenshots together, since dropping one per turn invalidates the prompt cache on every turn. Keeping the last three screenshots and pruning every 25 turns is a reasonable default.

Tool result clearing addresses only part of the growth. It reduces tokens and leaves thinking valid, yet cleared screenshots continue to count toward the image-count and request-size limits.